**`create_file_with_content` and upstream `400` errors**

`create_file_with_content` serves as the example of an upstream validation error in the partner-built Zoom plugin's MCP error reference. The reference warns that some tool calls succeed at the MCP protocol layer yet carry a downstream Zoom API validation error in the result payload. This tool can return the following when a parameter value is invalid, such as a bogus `parent_id`:

```
Upstream API returned error status code: 400 ... "message":"invalid param"
```

Correcting the argument value and retrying is the listed fix.